**Q: Going Max → Ultra mid-cycle. Do I have to wait until the next bill for the bigger API credit?**

You don't wait. Upgrading from Max to Ultra gives you prorated API credits right away, and from then on you receive $200 each billing cycle. For comparison, Max includes $100 a month.

These are the monthly credits for the Claude Platform that go to the Claude Console organization linked to your plan, for building your own apps and agents with the Claude API. The immediate grant is prorated, so budget on the full $200 starting with the billing cycles that follow the upgrade. Unused credits expire at the end of each cycle and don't carry forward.